# Rebuilding EFS storage: new bucket name or same command?

Several failures in Enterprise Frontier Safeguards (EFS, in beta) customer-owned storage on Amazon S3 end in a rebuild. Customer-owned storage keeps a workspace's Sealed Safety Data in a bucket in your own cloud account, and the rebuilds differ in what carries over.

**A new name during setup.** Suppose **Test setup** fails one check beginning "Another organization's External Storage". If a retest fails too, or no other Anthropic organization has used your AWS account, pick a new bucket name with its own key and roles. Enter it through **Connect storage**, since **Finish setup** holds on to the AWS account and bucket name from before. An identical failure on the new bucket goes to your Anthropic account team.

**A new name at save.** When that check is the only failure while saving a workspace, an error under **Sealed Safety Data storage** gets the same remedy. Under **Safety Case and Transcript storage**, contact your account team instead.

**A new bucket for old roles.** IAM roles with fixed names, such as `anthropic-efs-ingest`, can't receive Transcripts and Safety Cases. Retrying doesn't help, and the setup file must not be used to update that bucket. Change to a new bucket and select it under both storage settings before saving. On Claude Platform on AWS, ask your account team first. Never run a dialog file that has fixed role names; report it.

**The same command again.** This case is "Anthropic could not assume the verify role" after you altered `RoleDigest` in the CloudFormation command, with roles that aren't fixed-name or a bucket that passed before. If the successful stack's **Created time** matches your first deploy for this bucket, delete the stack. Its bucket and KMS key remain. Delete that unused bucket and any failed stack named in the dialog's command, then run the dialog's command with the dialog's file.